After a holiday sale, Noor's Voluum account is cluttered with finished campaigns, expired offers and traffic sources she no longer buys from. She handles marketing for a gift shop and wants to tidy up from inside Claude.

The Voluum plugin for Claude lists six archive tools, each named for one type of object, plus a tool named for clearing integration mappings:

```
archive_affiliate_networks
archive_campaigns
archive_flows
archive_landers
archive_offers
archive_traffic_sources
clear_integration_mappings
```

For Noor's cleanup, the names that match are `archive_campaigns`, `archive_offers` and `archive_traffic_sources`. Affiliate networks, flows and landers have their own archive tools as well. Voluum is a performance-marketing tracking and analytics platform, and the plugin works through Noor's own Voluum OAuth login against the live Voluum API, so she should be specific about which items she asks Claude to archive.